Component View and Client View, the embeddable and full-page interfaces of the Zoom Meeting SDK for Web, differ in API style and in event handling. Component View is Promise-based and subscribes or unsubscribes with `on()` and `off()`. Client View is built on callbacks and listens for events through `inMeetingServiceListener()`. The Component View syntax looks like this:

```javascript
// Subscribe
client.on('event-name', callback);

// Unsubscribe
client.off('event-name', callback);
```